**What Claude Code tells Claude about your account email**

Priya maintains a weather dashboard and asks Claude Code to try out several third-party data feeds. Some of them have a field for a contact address. She had been opening each session with a reminder: "Don't put my email into any of these unless I say so."

Claude Code 2.1.234 (August 17, 2026) added an instruction that covers this case. From that release, Claude was told to use the user's account email only to identify the user, and not to send it to unrelated services unless the user asks.

The exception is her own request. When Priya does want her address given to one particular feed, she asks for that in her prompt. Running `claude --version` shows whether her installation is 2.1.234 or later.